Legora's CEO, Max Junestrand, said that his legal technology company adopted Claude quickly because of its prior experience: "We are very familiar with AI implementation, so we were up and running with Claude in no time at all." Anthropic's customer story adds that the rapid deployment let Legora begin enhancing its platform immediately and get new capabilities to lawyers faster.